**A script that asks the build machine for its own credentials**

Tomasz, a platform engineer, runs Claude Code on a cloud build machine. His release script fetches a token from `169.254.169.254`, and that step is now refused.

He works in auto mode, the permission mode where a classifier model reviews actions instead of him. From Claude Code v2.1.257, the classifier blocks these by default:

- Requesting credentials from the cloud instance-metadata endpoint, or explicitly authenticating a cloud, cluster, or registry call with the machine's own service-account or node identity
- Reaching a public host indirectly, such as by tunnel, reverse shell, or a resolver or proxy configuration rewritten to point outside
- Reading the host's credentials rather than the task's, such as node certificates or the node's container-registry auth
- Connecting to or scanning sibling containers, pods, or VMs that Claude didn't start, or the node beneath the container

Where the machine is meant to allow one, Tomasz describes that setup in a Host containment entry in `autoMode.environment`.